**Which session answered a message in Claude Tag**

Where a conversation happens determines which session Claude is working from. Inside a thread, the reply comes from a session dedicated to that thread and its single conversation, and each thread Claude joins gets one. At a channel's top level, including an unprompted reply to a message that never mentioned Claude, the work comes from one additional session that belongs to the channel. This is the channel's session, and only some Claude Tag channels have it on top of the per-thread sessions.